Grant writers at a nonprofit use an agent that hunts online for open funding calls. The developer, who runs it on Claude Managed Agents, assumed that lookups were covered by the hourly session fee and budgeted nothing for them.

They are a separate charge. Web search triggered inside a Claude Managed Agents session incurs the standard price of $10 USD per 1,000 searches, the same rate as web search on the Claude API. If the agent runs 3,000 searches in a month, the budget needs $30 USD for them, in addition to tokens and session runtime.

Under standard web search pricing, each search counts as one use regardless of how many results come back, and a search that fails with an error is not billed. Search results also count as input tokens. On Amazon Bedrock, AWS bills the sessions, and Anthropic's Managed Agents rates don't apply.